**I want Terraform to stop managing our EFS bucket. Since it's protected from destroy, I can just delete its block from the file, yes?**

That would destroy it. In the Terraform setup file for Enterprise Frontier Safeguards (EFS) on Claude Platform, the KMS key, the S3 bucket, its settings and its policy each carry:

```hcl
lifecycle {
  prevent_destroy = true
}
```

Terraform therefore rejects any plan that deletes or replaces them, `terraform destroy` included. The protection lasts only while the blocks remain in the file. Remove a block, and the following apply destroys the resource it described.

To keep these resources while releasing them from Terraform, run `terraform state rm` on each one first.